Two sister companies, a brewery and a bottling plant, each have their own Claude organization and share one admin script. The brewery already uses a customer-managed encryption key (CMEK), while the plant has only been approved for one. Their developer wonders whether to expect identical failures when adding a repository for Claude in Slack.

The Claude Tag API (beta, Claude Enterprise organizations only) treats them as different cases when a request adds to a Claude Tag Bundle, which holds repositories, plugins, and other contents. The brewery, as a CMEK user, gets `403` `compliance_configuration_restricted`, `400` `cmek_operation_unsupported`, or `400` `cmek_not_ruled_out`. The plant gets `400` `cmek_not_ruled_out`, as does any organization where Anthropic cannot rule out such a key. This assumes no restricted compliance configuration, which would take precedence. Because both can receive `cmek_not_ruled_out`, that code alone doesn't reveal which case applies.